**Recognizing an organization user record from the Claude API**

A JSON object with an `id` such as `user_01WxYzAbCdEfGhJkMnPqRsTu`, which carries the `user_` prefix, and with `"type": "user"` matches the sample record of an organization member in the Claude API reference. That sample member has `"role": "admin"` and an `added_at` timestamp of `2024-10-30T23:58:27.427722Z`. These values come from the example response of the beta Get User endpoint, `GET /v1/organizations/users/{user_id}`, which retrieves a member by user ID.